To hand Claude a retrieved passage that it can cite, a developer needs the passage text, a descriptive title and a string identifying its origin. In the Claude API these map to `content` (an array of text blocks), `title` and `source`. The fourth mandatory field is `type`, and its value names the block: `"search_result"`.

```json
{
  "type": "search_result",
  "source": "https://docs.company.com/troubleshooting",
  "title": "Troubleshooting Guide",
  "content": [{"type": "text", "text": "If you encounter timeout errors, first check the configuration settings."}],
  "citations": {"enabled": true}
}
```